**Switching off Claude Code Review for one GitHub organization**

To turn off Claude's pull request reviews across one GitHub organization, an admin doesn't need to edit each repository. A single change on the organization's row handles it, and individually added repositories from that organization are switched off along with the others, so check whether any of them should keep getting reviews. On claude.ai, open **Organization settings > Claude Ship**, click **Edit** on the row for the organization in the **Repositories** table, and select **Off**.